Tokens read from the prompt cache, reported as `cache_read_input_tokens`, use none of the Claude API's default input token rate limit. Writing to the cache does use it, through `cache_creation_input_tokens`, and so do the tokens after the last cache breakpoint, reported as `input_tokens`. The count starts as an estimate at the beginning of a request and is corrected to the real input usage while the request runs. This behavior is called cache-aware ITPM, where ITPM stands for input tokens per minute.